At 2 a.m., a parking-garage support agent gives up on renewing one operator's Claude credentials after a server error and a failed second try. Forty more operators are due for renewal in the next few minutes.

A lost network connection, a `5xx` or a timeout can mean that `auth.claude.com` has a fault, and in Linked billing (the Claude Platform OAuth beta) each refresh sent into that fault can cost another customer connection. Once such a failure has made the app stop refreshing one customer, the procedure is:

1. Pause the other customers' refreshes.
2. Refresh a single customer as a test.
3. Resume the rest only after that refresh returns new tokens.

An `invalid_grant` on the test calls for trying another customer. Any other outcome keeps the rest paused while that failure is handled by the usual refresh rules.